A warehouse supervisor has a stock export where the headers sit three rows down and some lines are junk, and she wants a tidy sheet back. This is the kind of job Anthropic's xlsx skill covers. A skill is a folder of instructions that Claude loads for specialized tasks, and this one lives at skills/xlsx/SKILL.md in the anthropics/skills GitHub repository. It applies whenever a spreadsheet file is the primary input or output: opening, reading, editing or fixing .xlsx, .xlsm, .xltx, .csv or .tsv files, building a new spreadsheet, converting between tabular formats, or cleaning malformed rows, misplaced headers and junk data. Had she asked for a Word document, an HTML report, a standalone Python script, a database pipeline or a Google Sheets API integration, the skill's description says not to trigger it, even though tabular data is involved. The deliverable must be a spreadsheet file.